How long should a speed experiment go on? The maintainer of a houseplant care assistant on the Claude API keeps adding one more test each evening and has no rule for quitting. A measured latency search, which weighs many speed changes against each other on an eval under an approved budget, has four defined endings. The first is a finished plan: every lever in it has a measurement, and both the sweep (model, effort and thinking varied together) and the combinations of other changes have run. The second is a met speed target. An unattended search stops there; with the user present, the search says so and asks whether to continue, recommending "stop here". The third comes when money or time falls to the amount held back for the final re-run. The fourth is the user saying stop.